To keep Messages API inference on US-based infrastructure with a supported model, a developer using the Claude API can decide request by request or decide once for a workspace. Deciding per call means sending `inference_geo` set to `"us"` on each request to `/v1/messages`. Deciding once means giving the workspace a default inference geo, called `default_inference_geo`, in the Claude Console. Both routes are part of the data residency feature of Claude Platform.